**Trying out a plugin's MCP server on your own machine**

Confirming that a Claude Code plugin's Model Context Protocol (MCP) server works begins with defining the server in `.mcp.json` and installing the plugin locally (`.claude-plugin/`). The `/mcp` command then shows whether the server is listed. After that, the developer exercises tool calls from the plugin's commands and finally reads the logs from `claude --debug` for connection problems. This order is the local testing procedure of mcp-integration, a skill in the plugin-dev plugin.